Lasagna needs a sauce, and the sauce is a recipe of its own. A meal-kit company's `save_recipe` tool models this with a schema that refers back to itself. The developer doesn't want to rewrite it, yet he wants Claude to script price lookups for hundreds of ingredients.

He can do both in one Claude API request. Programmatic tool calling lets Claude's code invoke tools from a code execution container, using code execution tool version `code_execution_20260120` or later. A tool whose `input_schema` has a recursive `$ref` cannot be enabled for that, but the schema is accepted for direct tool calling.

For `save_recipe`, he omits `allowed_callers` or writes:

```json
"allowed_callers": ["direct"]
```

For the price lookup tool, he writes:

```json
"allowed_callers": ["code_execution_20260120"]
```

The direct-only tool doesn't stop the others from being called programmatically. Putting the code execution version on `save_recipe` would fail with a `400 invalid_request_error` containing `Circular $ref detected`.